`TaskCanceledException`, .NET's own class in `System.Threading.Tasks`, is what C# code catches for a client timeout in the Claude SDK, meaning the SDK stopped waiting. A connection failure before a response arrives is `AnthropicIOException` in C#. Python and TypeScript have SDK classes for the timeout, `APITimeoutError` and `APIConnectionTimeoutError` respectively. In both languages, `APIConnectionError` covers every connection failure before a response arrives, the client timeout included.